**The `src/core` directory in the Anthropic TypeScript SDK**

The Anthropic TypeScript SDK is kept in the repository `anthropics/anthropic-sdk-typescript`. One of the directories in that repository is `core`, found at the path `src/core`. It holds public modules that implement SDK functionality not specific to any one API resource.

Two properties define what the directory contains, and both apply to its modules at the same time.

The first property concerns scope. A resource, in this sense, is one particular part of the API that the SDK covers. Functionality is resource-specific when it exists for a single such part, and it is non-resource-specific when it is tied to none of them in particular. The modules in `src/core` implement the second kind of functionality.

The second property concerns visibility. The modules in `src/core` are public modules. The name `core` alone says nothing about whether code is public, so a reader might guess that the directory is private machinery. For the Anthropic TypeScript SDK that guess would be wrong.

A developer reading the repository can therefore treat `src/core` as the place to look for the TypeScript SDK's public modules whose job does not depend on a particular resource.